Claude Desktop fetches the Cowork workspace and its agent helper, which contains Claude Code, from `downloads.claude.ai`. If a device connected to Claude for Government can't get a complete, verified copy, the failure is reported in one of a few ways. A session may refuse to start with **Couldn't install Claude Code** or **Couldn't download Claude Code**, which Chat and Cowork phrase as "Host Claude Code binary not available" on versions before 6.6395.0. The app may instead show **Failed to start Claude's workspace** above a download error, or **Couldn't download Claude's workspace**.